Monday's comparison at an online auction site finds a suspicious mismatch between logged sign-offs and live security results. On Tuesday the calls for that organization fail, and on Wednesday the mismatch appears again. The developer wonders whether to open a ticket.

The Security posture daily check, which uses the Compliance API on Claude Platform, says yes. A Look into verdict is acted on only when the next run that reads the organization shows it again. A run that did not read the organization neither counts nor restarts the wait, so Wednesday is the confirming run.

Two exceptions apply. A `completed` attestation created after your first run is flagged at once when the first run that compares it shows a `null` `attestation` and `status` `failed` with a `current_value`. Mismatches where your store lacks an activity follow the placeholder rules instead, which re-read the Activity Feed before storing a stand-in record.